**`ant` CLI flags for Claude Models on Google Cloud (Anthropic managed)**

The `ant` CLI accepts four flags that mirror the SDK client settings for Claude Models on Google Cloud (Anthropic managed):

* `--google-cloud-project` sets the project ID.
* `--google-cloud-workspace-id` sets the workspace ID.
* `--google-cloud-location` sets the location.
* `--google-cloud-base-url` sets the base URL.

The CLI switches to this offering when the project, workspace ID or location is set. It does not switch on `GOOGLE_CLOUD_PROJECT` alone, on the base URL alone, or on those two together.